**Taking back a site permission in Claude in Chrome**

After choosing "Always allow actions on this site" in Claude in Chrome, a paid-plan feature, you might later want to check that grant or withdraw it. The list titled "Your approved sites" shows every site with "always allow" status. In the same place you can revoke a particular website's permissions and look through your permission history. All of this is on the Permissions page, which opens when you select "Extension settings" from the side panel's three-dot menu.